A project scheduler at a construction firm must plan around a lead engineer who may join an Anthropic training program. He needs the steps in order and the length of each.

Anthropic's Frontier Deployed Engineer Residency, part of Claude Frontier Academy, has three stages. First comes the intensive, which lasts 4 days: three days in person building a Claude system for a simulated enterprise, then a fourth day graded on a new scenario. Second is the residency, 12 weeks in which the resident leads a Claude deployment at their own organization. Third is the credential stage, an assessment on a final practical held after the 12 weeks. Passing the intensive earns the Claude Resident Engineer badge, and the final practical is the route to the Claude Frontier Deployed Engineer badge. The scheduler can note that the longest stage centers on a deployment at the firm itself.